A developer whose Claude integration already calls tools successfully may still want it to be more reliable, feel more responsive, and cost less to run. The same developer may also want to go beyond self-defined tools and add the ones Anthropic provides. Claude Academy (academy.claude.com) covers those goals, in that order, in its course "Tool use with the Messages API". It is aimed at people whose tool use already works, not at those building their first tool call.